Nadia, an IP specialist at a bicycle maker, has just received Claude's memo on a consulting agreement. She wants to know who may see it and what must happen before anything goes outside the company.

The `/ip-clause-review` skill in the ip-legal plugin of Anthropic's claude-for-legal repository says that the memo and the underlying agreement may be privileged, confidential or both, and that the memo inherits that status from the agreement. Claude prepends a work-product header taken from `## Outputs` in this file:

```
~/.claude/plugins/config/claude-for-legal/ip-legal/CLAUDE.md
```

The header differs by user role. The skill's handling instructions are to distribute the memo only within the privilege circle, to mark and store it where privileged materials live, and to strip the work-product header before any external delivery. Nadia should follow those steps before forwarding anything.